The `cold-start-interview` skill belongs to the ai-governance-legal plugin in Anthropic's claude-for-legal GitHub repository. It sets up the plugin by interviewing the user about their practice. Its scripted opening lists four jobs the plugin will help with: AI impact assessments, vendor AI reviews, use case triage, and "keeping an eye on when the regulations move under you." The opening then says that before doing any of that work, the plugin needs to know "what kind of AI governance shop this is," and it estimates ten to fifteen minutes for the conversation.